**I ran the same query twice with the Claude Agent SDK and `cache_creation_input_tokens` still isn't zero on the second run. Is caching broken?**

That is expected. On a cold cache, the first run shows mostly `cache_creation_input_tokens` and the second mostly `cache_read_input_tokens`. Creation does not reach zero on repeats, because the tool-calling loop makes multiple API requests per query and each one extends the cached prefix. Look for creation shrinking while reads grow. In Python, with `options` as your `ClaudeAgentOptions`:

```python
for i in range(2):
    async with ClaudeSDKClient(options=options) as client:
        await client.query("Coffee, $6")
        messages = [m async for m in client.receive_response()]
    usage = messages[-1].usage or {}
    print(usage.get("cache_creation_input_tokens", 0),
          usage.get("cache_read_input_tokens", 0))
```

If earlier calls used the same options, the cache is already warm, and even the first run shows substantial reads.